**`usage.input_tokens` as the full-price baseline in prompt caching**

`usage.input_tokens` counts the uncached tokens of a Claude API request, and these are charged at full price. The two prompt caching counters are priced relative to that. Tokens in `usage.cache_creation_input_tokens`, which were written to the cache, cost about 1.25x. Tokens in `usage.cache_read_input_tokens`, which were served from the cache, cost a fraction of full price. That fraction differs by model, so no single read multiplier applies to every Claude model.